For a campus operations screen, Ingrid wants three Zoom Phone views: where users are right now, where IP phones are right now and which locations are tracked. She guessed that one location permission would serve all three.

Each view has its own. The partner-built Zoom plugin in anthropics/knowledge-work-plugins includes a granular scopes reference that ties Zoom API endpoints to OAuth scopes, the permission strings an app requests. According to it, the Dashboard endpoints map as follows:

- "List real time location for users" uses `phone:read:realtime_location_users`.
- "List real time location for IP phones" uses `phone:read:realtime_location_devices`.
- "List tracked locations" uses `phone:read:list_tracked_locations`.

Every one takes an `:admin` or `:master` suffix, for example `phone:read:realtime_location_devices:master`. The IP phone scope says `devices` rather than phones, a detail Ingrid has to copy exactly.